**`server_timeout_minutes` and Message Batches**

`server_timeout_minutes` can't be set on a request in a Claude Message Batch. The Java and PHP SDKs name it `serverTimeoutMinutes`, and C# and Go name it `ServerTimeoutMinutes`. For a batch request that enables Resumable Messages (beta header `resumption-2026-10-08`), reaching the default server timeout doesn't always end the work: the request might keep running instead of stopping. If it does pause, resume it the way any other pause is resumed, by sending its resumption token back.